# Shell commands and pypdf compared in the research-agent `pdf` skill

The `pdf` skill in the research-agent demo of anthropics/claude-agent-sdk-demos offers both command-line tools and Python code for handling existing PDF files. The two routes overlap for some jobs and not for others.

| Job | Command line | Python with pypdf |
|---|---|---|
| Merge | `qpdf --empty --pages ...` or `pdftk file1.pdf file2.pdf cat output merged.pdf` | `writer.add_page(page)` |
| Split | `pdftk input.pdf burst` | One page per file |
| Rotate | `pdftk input.pdf rotate 1east output rotated.pdf` | `page.rotate(90)` |
| Extract images | `pdfimages -j input.pdf output_prefix` | No recipe given |
| Add a password | No recipe given | `writer.encrypt("userpassword", "ownerpassword")` |

Where the routes overlap, the skill's quick reference table states its preferences. It calls pypdf the best tool for merging and for splitting, and it calls qpdf the best tool for a merge done on the command line. The pdftk commands come with a condition: the skill lists that tool for use if it is available.

Image extraction is a shell job in this skill. The `pdfimages` program belongs to poppler-utils, and the command in the table writes every image in the document to numbered files named `output_prefix-000.jpg`, `output_prefix-001.jpg` and so on.

Adding a password is a Python job. The recipe copies all pages from a `PdfReader` into a `PdfWriter`, and the encryption call happens before the output is written:

```python
reader = PdfReader("input.pdf")
writer = PdfWriter()

for page in reader.pages:
    writer.add_page(page)

writer.encrypt("userpassword", "ownerpassword")

with open("encrypted.pdf", "wb") as output:
    writer.write(output)
```

The first argument to `encrypt` is the user password, and the second is the owner password.